**Does a Bedrock session response only give me the agent's ID? I figured I'd see just a reference there.**

It shows more than an ID. In the example response of the beta Get Session (Amazon Bedrock) endpoint for Managed Agents, the session carries an `agent` object with the agent's configuration embedded in it. That object has eleven fields: `id`, `description`, `mcp_servers`, `model`, `multiagent`, `name`, `skills`, `system`, `tools`, `type` and `version`.

In the example, `id` starts with `agent_` (`agent_011CZkYpogX7uDKUyvBTophP`), `type` is `agent`, `version` is `1`, and `name` is `My First Agent`. The `mcp_servers` array is empty and `multiagent` is `null`. The `system` field holds the agent's system prompt text, so the example session shows its agent's instructions, model and tools in the same payload.